Copying a colleague's Terraform file seemed like the quick route for a ski resort's developer, whose lift-pass support agent has to run on Amazon Bedrock. The colleague's file targets the Claude API and uses `anthropic_beta_agent`, which is the wrong family here.

For Claude Managed Agents on Amazon Bedrock, the Anthropic Terraform provider (in beta, so expect breaking changes) has its own resource types, including `anthropic_beta_bedrock_agent`, `anthropic_beta_bedrock_memory_store` and `anthropic_beta_bedrock_memory`. A Bedrock configuration uses only the Amazon Bedrock types. Its provider block leaves out `organization_id`:

```hcl
provider "anthropic" {
  platform       = "bedrock"
  aws_region     = var.aws_region
  aws_account_id = var.aws_account_id
}
```

Both variables are declared by the developer. Before running, `AWS_BEARER_TOKEN_BEDROCK` must be unset or the provider stops, and Terraform has to run as an IAM role, not an IAM user.